**Q: I administer a Claude apps gateway, and our policy doesn't allow Opus 4.6. What model will Claude Desktop start on for our users?**

Sonnet 5.5, under the gateway's built-in model list. Claude Code 2.1.332 (November 25, 2026) changed that list so that Sonnet 5.5 replaced Sonnet 4.5 as its second model. With the change, Claude Desktop starts on Sonnet 5.5 where a policy allows no Opus 4.6, which matches your setup. Any internal guidance that still names Sonnet 4.5 as the second model in the Claude apps gateway's built-in list describes the list before that release.